SSH passwords (including saved ones), key passphrases, and all traffic of a Claude Desktop SSH remote session are visible to an OpenSSH client that has been swapped out. Such a swap is possible when the client lives under `AppData\Local` on Windows, where the user or any program running as that user can replace it along with the files it loads, and where the user can bypass `sshHostAllowlist` and `sshClientPath`. For this reason, administrators should install the client under Program Files if their packaging permits.